Why would a freshly saved workspace need harmless test prompts instead of real ones? On Claude Models on Google Cloud (Anthropic managed), there can be a delay between saving a storage choice and that choice working. In the interval, Sealed Safety Data might end up in storage that Anthropic manages, not in the customer's own bucket. The rule that follows is to send the workspace nothing but test requests free of sensitive data until the bucket selection takes effect. This caution is part of setting up Enterprise Frontier Safeguards (EFS), a beta feature.